"Both run on AWS, so they share a model name, right?" A developer at a ski resort asks this while upgrading two services to Claude Sonnet 5.6. The lift-status bot calls the Amazon Bedrock `Converse` API, and the lesson-booking helper uses Claude Platform on AWS.

The two platforms name the model differently:

| Platform | Claude Sonnet 5.6 ID |
| --- | --- |
| Amazon Bedrock (`bedrock-runtime`) | `global.anthropic.claude-sonnet-5-6` |
| Claude Platform on AWS | `claude-sonnet-5-6` |

The Bedrock ID belongs to the `bedrock-runtime` endpoint, which covers the `InvokeModel` and `Converse` APIs, so the lift-status bot takes the long form. Its `global` prefix lets AWS route requests worldwide. Keeping them in one geography requires that geography's prefix, which Claude Sonnet 5.6 might not take. The booking helper on Claude Platform on AWS uses the plain ID with no prefix.